**True or false: five claims about Claude Haiku 4.5**

**1. "The Converse API on Amazon Bedrock can serve Claude Haiku 4.5."** True. The model is offered on the `bedrock-runtime` endpoint, which is where Amazon Bedrock provides the InvokeModel and Converse APIs.

**2. "On `bedrock-runtime`, the model is named by its Claude API ID."** False. That endpoint uses Bedrock-style model IDs. The Claude API ID is `claude-haiku-4-5-20251001`, while an InvokeModel or Converse request should name `global.anthropic.claude-haiku-4-5-20251001-v1:0`.

**3. "Amazon Bedrock has a single ID for this model."** False. It has two. The short form `anthropic.claude-haiku-4-5` is one Amazon Bedrock ID, and the longer form with the `global.anthropic.` prefix and `-v1:0` suffix is the one that belongs to `bedrock-runtime`.

**4. "The system prompt that Claude Haiku 4.5 uses on claude.ai is unpublished."** False. Anthropic makes it public in the system prompts release notes of the Claude Platform documentation. The published text is the prompt used on claude.ai and in the Claude apps.

**5. "The system card and the system prompt are the same document."** False. The system card reports the safety evaluations of Claude Haiku 4.5 and the deployment decisions made for it, and it lives at https://www.anthropic.com/claude-haiku-4-5-system-card. A developer who wants evaluation results should read the card, and one who wants the prompt text from the Claude apps should read the release notes.